The Payhawk plugin for Claude, which brings spend management into Claude, lists its tools on its Claude marketplace page. Among them is a set whose names concern expenses, approvals and cards:

```
create_expense
get_expense
get_expense_report
get_expense_category
get_expense_approval_status
approve_or_return
complete_expense_review
confirm_expense_subscription
add_comment
create_card_request
get_card_request
get_card
```

These twelve are part of a longer tool list for the plugin.